How can a company tell that the workspace meant for its customers' Claude Platform traffic was set up correctly for Enterprise Frontier Safeguards (EFS)? One check is in the side panel that the Claude Console's Workspaces page shows for that workspace. The panel should display either **My organization (approved user profiles only)** or **My organization**, and the item that carries this value is **Case review by**.